`GET /v1/compliance/apps/sessions/local` lists local sessions (sessions on users' machines) in the Claude Compliance API, and it is the check to run after a `Local session not found.` 404. If the session no longer appears there, its content has aged past retention or it is otherwise no longer in an organization the key can read. Its transcript is not retrievable, so remove the ID from your queue.